How much recent work disappears if the agent servers go back one version? The product owner of a furniture-restoration quoting tool wants that answer before approving anything, and on self-hosted Claude Managed Agents it depends on which of two rollback methods applies.

An upgrade migrates the database, and that migration can't be reversed. What decides the method is whether the old release, the one that ran before the upgrade, can run on the migrated database.

- **Redeploy** the old release when it accepts the migrated database. Every record is kept.
- **Restore** the backup when the old release refuses the migrated database. Everything written since the backup started is lost.

Keeping database records doesn't guarantee healthy sessions. After a redeploy of 0.16.x or earlier, sessions that the new release served can fail or end and can lose their `/workspace` files.